**Decision Guide: Which Follow-Up to Request After Claude Drafts an Impact Report**

Once Claude has drafted a nonprofit's impact report from program data, the same conversation can produce further outputs. The choice depends on who must be convinced and where they will encounter the material.

**Start with the reader's priorities.** Tell Claude who will read the output and what matters to them, since the same data tells different stories to different people.

| Reader | What matters to them |
|---|---|
| Foundation officers | Cost-effectiveness and scalability |
| Board members | Strategic insights and risk assessment |
| Individual donors | Personal stories and community impact |

**If several groups each need a written report,** ask for stakeholder-specific versions that share a unified voice. The foundation version emphasizes measurable outcomes and cost-effectiveness, the donor version highlights individual stories and community impact, and the board version carries strategic insights and operational metrics.

**If the board will see the results at a meeting,** ask Claude to convert the report into PowerPoint:

> Convert this report into a 10-slide PowerPoint presentation for our board meeting. Lead with impact, use visuals heavily, keep text minimal. Include the key data points but focus on story and achievement.

**If donors need to grasp the impact quickly,** request social media content. Claude can pull out the 5-6 most compelling statistics and write a shareable post for each, with a short caption explaining why that metric matters.